# Two coordinate conventions compared in the anthropics/skills pdf skill

The pdf skill in Anthropic's anthropics/skills repository handles fillable and non-fillable PDF forms with different scripts, and the two paths measure vertical position from opposite edges of the page.

| | Fillable forms | Non-fillable forms, Approach A |
|---|---|---|
| Script | `extract_form_field_info.py` | `extract_form_structure.py` |
| Output file | field_info.json | form_structure.json |
| Position format | `rect` as [left, bottom, right, top] | x0, top, x1, bottom for labels, in PDF points |
| Where y=0 lies | Bottom of the page | Top of the page, with y increasing downward |

On the fillable path, positions are matched against pictures of the form. Claude renders the PDF with `python scripts/convert_pdf_to_images.py <file.pdf> <output_directory>`, run from the directory containing FORMS.md, and gets one PNG per page. While analyzing those images to identify the fields, it is told to convert each `rect` from PDF coordinates to image coordinates.

On the non-fillable path, Approach A ("Structure-Based Coordinates") works from the output of this command:

```
python scripts/extract_form_structure.py <input.pdf> form_structure.json
```

The file has four parts. Under `labels` is every text element with its exact coordinates. Under `lines` are the horizontal lines that define row boundaries. The `checkboxes` part holds small square rectangles that are checkboxes, with their center coordinates, and `row_boundaries` gives row top and bottom positions calculated from the horizontal lines.